**Q: Our Claude Tag AWS connector uses STS credentials and suddenly returns `InvalidClientTokenId`. I thought expiry would show up as `SignatureDoesNotMatch`?**

It doesn't; these are separate failures. On an **AWS SigV4** custom connector in Claude Tag, a session token that has expired or been dropped makes AWS reject the request with a token error, and `InvalidClientTokenId` is an example of one. `SignatureDoesNotMatch` signals something else: that the request AWS received differs from the one that Agent Proxy, Claude Tag's signing layer, signed.

For the token error, rotate all three fields on the connector: access key ID, secret access key, and session token.